Copying files into and out of sandboxes with the Files API adds a dependency to a Kubernetes deployment of self-hosted Claude Managed Agents: its sandbox pods need one more image before they can start. That image is named `cma-filesync`. Whenever you move such a deployment to a new release, take the new archive, build the image from it, and push the result.